Malik runs IT support at a design agency and keeps the onboarding guide for new hires. The guide's screenshots of the Claude Code login showed one web address, but a new employee reported being sent to a different domain and asked whether that was expected.

It was expected. Claude Code 2.1.7 changed the OAuth and API Console URLs from console.anthropic.com to platform.claude.com. The change applied to both sets of URLs: those for OAuth, which is used during login, and those for the API Console. An employee on version 2.1.7 would therefore meet platform.claude.com where the old screenshots showed console.anthropic.com. Malik's fix was to replace the old domain in his guide's text and screenshots with platform.claude.com.